**Node.js and the `claude-for-msft-365-install` plugin**

Node.js is a prerequisite for two connection paths in the `claude-for-msft-365-install` plugin, which deploys the Claude for M365 Office add-ins through third-party platforms. The Amazon Bedrock and Google Cloud Vertex AI paths both use it for generating and validating the add-in manifest. The setup wizard, `/claude-for-msft-365-install:setup`, checks whether Node.js is present and prompts for installation if it is missing.